# Decision Guide: Which Body of Rules Governs This Bar Question?

This guide follows the `bar-prep-questions` skill in the Law Student plugin of Anthropic's claude-for-legal repository. The skill has Claude classify every practice question by the rules that govern it and state the classification.

**Does your jurisdiction give a pure Uniform Bar Exam (UBE)?** If so, you sit the MBE, MEE and MPT under one set of rules, with no state-specific content. Community property is irrelevant on such an exam. The skill's community property states are CA, TX, AZ, NV, NM, WA, ID, LA and WI, and California tests the subject on its state-specific essays.

**Does your UBE state add a state law component?** Many do, the NY Law Exam and the DC Mandatory Course being examples. The component is pass/fail or supplementary and stays out of the UBE score.

**Does your state keep its own exam or essay day?** Louisiana's civil-law exam shares almost nothing with the UBE. Florida, Virginia and several others hold state-specific essay days, either alongside the MEE or in place of it.

**What kind of question is in front of you?**

- General, federal or majority-rule questions take the UBE/majority rule as correct. This covers MBE-style items, federal courts, the federal evidence and civil procedure rules (FRE, FRCP), constitutional questions and common-law core.
- Jurisdiction-specific questions take your jurisdiction's rule. Examples are CA professional responsibility, CA Evidence, community property, the LA civil code and NY Law Exam topics.

**Which portion of the exam is it?** On the MBE and MEE, apply the UBE/majority rule unless told to apply state law. On a state-specific essay day, such as California's essay subjects, the NY Law Exam or the Florida state essay, default to the jurisdiction's rule. Check the call of the question each time.